**When to take down the "retrying" notice**

Sofia's support console, built on the TypeScript Agent SDK, displays a notice while a subagent backs off after an API error. She hides it once the attempt count reaches the maximum, yet the subagent is sometimes still waiting afterward. The counters in `subagent_retry` (Agent SDK v0.3.214 or later) are the wrong signal, because `attempt` can exceed `max_retries` under persistent retry.

Two events should clear the notice. One is a later `tool_progress` message for the same `parent_tool_use_id` that has neither `subagent_retry` nor `heartbeat: true`. The other is the arrival of the tool's result message. A frame with `heartbeat: true` only reports liveness, so the notice stays up when one comes in.

```typescript
if (message.type === "tool_progress") {
  if (message.subagent_retry) {
    notices.set(message.parent_tool_use_id, message.subagent_retry);
  } else if (!message.heartbeat) {
    notices.delete(message.parent_tool_use_id);
  }
}
```

Her handler for tool results deletes the entry as well.